A hotel group's agent updates room rates by clicking through partner booking portals, and it asks a second model for guidance when a pricing rule is ambiguous. The team changes the main model to Claude Fable 5.2 on Google Cloud Vertex AI, and screen-control requests start returning 400.

The agent still declares `computer_20251124`, the earlier computer use tool. Claude Fable 5.2 rejects it with a 400 on every platform except Amazon Bedrock. The replacement is `computer_toolset_20260801`.

The second-opinion setup needs a change as well. With the advisor tool, the model doing the work is the executor and the one consulted is the advisor. A Claude Fable 5.2 executor accepts only `claude-fable-5-2` or `claude-mythos-5-2` as its advisor. The Mythos option requires a verified organization, so the hotel group names `claude-fable-5-2` in place of its current Opus advisor.